A move from standalone Claude Design (claude.ai/design) to Claude can be stopped by something other than the project's files. If Artifacts, Design or Design systems are off for the organization, or missing from the person's role, an organization owner is the one to ask. Billing that needs attention is fixed by the account holder on Pro or Max, and raised with an owner on Team or Enterprise. When another move is running, wait, then check whether the project is already in Claude before restarting. Empty projects don't move. If nothing is fixable, "Download project" keeps a copy of the files.